**Q: Which interface does my C++ class implement to receive raw frames from the Zoom Video SDK on Windows, and which headers does it need?**

Inherit from `IZoomVideoSDKRawDataPipeDelegate` and override its two callbacks: `onRawDataFrameReceived(YUVRawDataI420* data)` for frames and `onRawDataStatusChanged(RawDataStatus status)` for changes in the stream's state. The `RawVideoCapture` class in the Zoom plugin's Raw Video Capture example, in Anthropic's knowledge-work-plugins repository, includes the SDK headers `zoom_video_sdk_interface.h` and `zoom_sdk_raw_data_def.h` and uses the `USING_ZOOM_VIDEO_SDK_NAMESPACE` macro. A shortened version of its header shows the shape:

```cpp
#include "zoom_video_sdk_interface.h"
#include "zoom_sdk_raw_data_def.h"

USING_ZOOM_VIDEO_SDK_NAMESPACE

class RawVideoCapture : public IZoomVideoSDKRawDataPipeDelegate {
public:
    RawVideoCapture(const std::string& outputPath);
    ~RawVideoCapture();

    void onRawDataFrameReceived(YUVRawDataI420* data) override;
    void onRawDataStatusChanged(RawDataStatus status) override;
};
```